Lifecycle event hooks are part of the specification work planned by the Model Context Protocol (MCP) Interceptors Working Group in its 2026-04-21 charter. They are planned for five kinds of MCP operation: tool calls, resource reads, prompt gets, sampling, and elicitation. The hooks are also meant to be extensible to context operations outside MCP, such as LLM completions and custom application-specific workflows. They belong to the proposed interceptor primitive, whose validators return pass/fail decisions and whose mutators transform payloads.